The system init message in a Claude Agent SDK stream has a `tools` array, and when structured outputs are enabled that array includes `StructuredOutput`. Structured outputs are enabled by passing a JSON Schema through `outputFormat` in TypeScript or `output_format` in Python. The listed tool is the one Claude Code adds to the session so that the agent can return its schema-shaped answer; the developer does not define it.